A stored `enabled` value of `true` doesn't survive omission from a Claude Tag Terraform configuration. The apply clears it on the channel or workspace resource, which then inherits the setting. If the inherited value is `false`, Claude turns off there. Declaring the value in `settings` prevents the clearing:

```hcl
settings = {
  enabled = true
  # also declare the other settings you want to keep
}
```

These resources use the Claude Tag API, a beta for Claude Enterprise organizations only.